Over a year of client projects, a consultant has hooked Claude up to five outside services by URL. Today she only needs help editing a proposal, yet all five are still active. She doesn't want to delete them, because two clients return next quarter.

These are custom connectors, links from Claude to unverified remote MCP (Model Context Protocol) servers whose tools can read and change data. Switching off connectors that aren't in use is one of the security precautions for them, and it doesn't require removal.

In a conversation, she clicks the **+** button, finds each connector under **Connectors** or **Plugins**, and turns its toggle off. Outside a project, a connector that is turned off also stays off in her new chats until she turns it back on with the same toggle.